**`oidc.scopes` (Claude apps gateway)**

`scopes` in `gateway.yaml` fully overrides the OpenID Connect scopes that the Claude apps gateway requests. The default is `[openid, profile, email, offline_access]`. Set it when your identity provider rejects scopes it doesn't recognize or needs a custom scope to emit groups or email. The list must include `openid`. Dropping `offline_access` disables refresh tokens, and developers then re-run the browser login every `session.ttl_hours`.

```yaml
oidc:
  scopes: [openid, profile, email, offline_access]
```